A grocery delivery company has two Claude features on Amazon Bedrock. Substitution suggestions use Claude in Amazon Bedrock (`bedrock-mantle`), and an older driver-notes summarizer uses the Converse API on `bedrock-runtime`. A manager assumes that moving both to Claude Platform on AWS, the Anthropic-operated offering, is the same job twice.

The substitution feature is the smaller job, because its request body is already in Messages API format. It needs a new base URL (`aws-external-anthropic.{region}.api.aws`), a new SigV4 signing service name (`aws-external-anthropic`), new model IDs (for example, `anthropic.claude-haiku-4-5` becomes `claude-haiku-4-5`) and the added `anthropic-workspace-id` header.

The summarizer needs those same kinds of changes plus a rewrite. Code built on Converse or InvokeModel must have its request and response shapes converted to the Messages API format. For the summarizer, that touches both the code that builds prompts and the code that reads Claude's replies.